**Sequence of work: writing a tabular-review spreadsheet**

The Excel Output Spec for the tabular-review skill (corporate-legal plugin, in Anthropic's anthropics/claude-for-legal repository) gives Claude instructions that can be read as three stages.

**First, the tool.** With Claude in Excel / the Office agent available, Claude builds the workbook directly in Excel. The spec prefers this route because it keeps formatting, handles cell comments natively and lets the reviewer use their native tool. Without the agent, Claude turns to openpyxl and tests for it with `python3 -c "import openpyxl"`. A missing package leads to an offer to run `pip3 install openpyxl` or to a CSV fallback.

**Second, before any cell is written, the text is neutralized.** Contract quotes, party names, registered agent data and CLM exports come from counterparties, and the spec regards such text as attacker-controlled. In Excel, Sheets or CSV, a leading `=`, `+`, `-`, `@`, tab or newline will be interpreted as a formula or break the row structure. Claude prefixes a single quote to text drawn from a document, a tool result or a user paste, so that `'=SUM(A1:A10)` displays as text without executing. Headers that Claude controls and values that it computes count as safe. The spec makes this step mandatory, describing a spreadsheet that triggers a macro or exfiltrates data via DDE as a supply-chain attack on the user.

**Third, the grid.** On the main sheet, `Review`, the first row is a merged work-product header from the plugin config's `## Outputs` section and the second row carries column labels. Documents begin at row 3, one per row, with the name or path in column A and the schema columns, in schema order, from column B onward.